A backend engineer at a logistics company connects with her app's own credentials, sees the available Zoom board tools come back, and is about to mark the integration as finished. That result proves less than it seems to. According to the Whiteboard MCP reference in the Zoom plugin for Claude (a partner-built plugin in anthropics/knowledge-work-plugins), Server-to-Server OAuth, abbreviated S2S, can reach the Zoom Whiteboard MCP gateway and complete protocol discovery through `tools/list`. Execution of the Whiteboard read tools, however, must be validated separately for each app.

Discovery and execution are therefore two different checks. After `tools/list` succeeds, she still has to run a read tool such as `list_whiteboards` or `get_a_whiteboard` with her S2S token and confirm that it executes. A token that lacks the expected scopes (permissions) can produce a runtime error about missing scopes.